**Q: I'm new to these teacher skills and curious about something. Once Claude has found my state's social studies standard, what does it hold on to, and will it reword the standard to make it friendlier?**

Claude keeps three things, and it is told to leave the wording alone. After resolving a Social Studies standard in the Learning Commons Knowledge Graph, the standards connector included with Claude for Teachers, Anthropic's `k12-lesson-differentiation` skill directs Claude to extract the verbatim statement text, the standard's `code` and its `caseIdentifierUUID`. That last value is the identifier that later graph calls need, so the skill says to store it, describing it as "required for all subsequent calls." On wording, the instruction is "Use statement text verbatim in all output." A paraphrased version of the standard's statement would go against that rule.